The tool that replaces a handoff in step 4 of Anthropic's single-agent-loop-kit skill is a wrapper around an existing subagent. It runs the subagent in a fresh context with one brief and returns when the subagent is done. It is named for what it does, so `diagnose_device` rather than `call_diagnostics_agent`, and it carries a description of when to use it. Before it is built, `templates/tool_spec.md` is filled in for it. Its "Returns" entry is the one exception to that template: the tool gives back a conclusion with its evidence, not raw data.